**Q: I build valuation models in Excel all day and make the decks in PowerPoint afterwards. Can Claude pull in data from financial providers, and which ones do people typically hook up?**

Yes, through connectors, which link external tools so Claude has context beyond your open file. For financial data, the common connectors used with Claude for M365 (the Excel, PowerPoint, Word, and Outlook add-ins) include S&P Global, LSEG, and Daloopa. Any custom connectors your organization has enabled can be used too, though custom connectors can introduce security risks.

To see your options, click **+** below the chat input and select **Connectors**. This describes signing in directly with your Claude account. Through a third-party platform such as Amazon Bedrock or Microsoft Foundry, your connectors are the MCP servers your admin configures.